**`videoHelper` and `audioHelper` in the macOS session join example**

`videoHelper` and `audioHelper` are the helpers on `videoSDK` that start media in the Zoom plugin's macOS example for the Zoom Video SDK. The Swift code uses them after the `videoSDK.joinSession` call. Video is started first with `startVideo()`, audio follows with `startAudio()`, and each call is marked with `try`.

```swift
try videoSDK.videoHelper.startVideo()
try videoSDK.audioHelper.startAudio()
```